**Nobody gave me acceptance criteria for this deliverable, so I assume I should skip the Managed Agents outcome and just send a message. Right?**

No. A missing rubric is no reason to drop the outcome, the Claude Managed Agents (beta) loop that iterates, grades and revises a deliverable. Draft a starter rubric from the task description: 5-10 concrete criteria covering the artifact's format, required content and quality floor. Mark it as something to tune. Here is an event for the Python SDK:

```python
# Starter rubric: tune before relying on it
RUBRIC_MD = """
- Output is an .xlsx file
- Revenue projections use 5 years of historical data
- The discount rate is stated
- Assumptions are listed on their own sheet
- No cell shows a formula error
"""

event = {
    "type": "user.define_outcome",
    "description": "Build a DCF model for Costco in .xlsx",
    "rubric": {"type": "text", "content": RUBRIC_MD},
}
```